**Reading full verdicts after a plugin scan**

A workflow that needs the complete result of a plugin policy review, beyond a list of failing names, can read it as a JSON array. Each verdict in that array carries `name`, `passes`, `summary`, `violations`, `may_make_external_network_calls` and `may_download_additional_software`. The array is published as the `scanned` output of the `scan-plugins` action from the anthropics/claude-plugins-community repository.